**Q: Format for ledger lines in math-proof siege? And where does the judge write them?**

A: In round r of a `/math-proof:siege` run, the judge sub-agent writes `DIR/round{r}_ledger_block.md` in the run directory DIR. The file contains only that round's new lines for the claims ledger, one per line, each in one of four forms:

```
PROVED: one-sentence claim — locator
REFUTED: one-sentence claim — locator
OPEN: one-sentence claim — locator
RETRACT 4: one-sentence reason entry 4 no longer stands
```

The locator is the stem of the result file, for example `round2_q3`. A RETRACT line names the number of an existing entry and gives a reason instead. These lines are appended verbatim to the ledger, with the numbering added for the judge.